**The bot answered the same message twice after a crash**

Lena's community-moderation bot crashed, restarted, and replied a second time to a message it had already handled. She went looking for a sequence number to compare and found none.

The bot receives messages through the MCP (Model Context Protocol) Events extension, SEP-3415 (created 2026-10-05, status Final). It makes no protocol-level guarantee of event ordering, exactly-once delivery or transactional consistency, and it has no logical clocks, sequence numbers or ordering constraints across subscriptions.

Two tools are provided instead. A cursor, the server's opaque marker of stream position, lets the client pick up where it left off after a disconnect or crash. The `eventId` on each event allows client-side deduplication within a subscription. Events have the form `{eventId, name, timestamp, data, cursor}`, so Lena's bot can remember the IDs it has handled and discard duplicates that arise during reconnection.